A slide worker's `agent.tool_execution` span in Claude for PowerPoint records one tool call made while Claude builds several slides at once with `delegate_slides` (Claude account sign-in only). On success, `tool.output` holds the text that the worker received, without pictures. The span has no `tool_run` event, and its duration includes any wait behind the worker's earlier edits and checks of the same slide. On refusal, `tool.error_type` explains why: `blocked` when the call names another slide, and `unknown_tool` when it names a tool outside the worker's set. The add-in sends these spans to a custom OpenTelemetry collector.